**Flag position around the `agents` subcommand in Claude Code**

`--settings`, `--setting-sources`, and `--plugin-dir` can be written either before or after the word `agents` in a `claude agents` command. `--add-dir` and `--mcp-config` are stricter and belong after it. With either of those two placed ahead of `agents`, the command `claude agents --json`, which prints sessions as a JSON array, fails with an `unknown option` error. The command opens agent view, a research preview feature. This ordering is correct:

```bash
claude agents --settings ./ci-settings.json --add-dir ../shared-lib
```